A business development analyst has a list of thirty rival drugs and one week, and she cannot study every one of them in the same detail. The asset-comps skill in Anthropic's anthropics/life-sciences GitHub repository settles that trade-off in Phase 2, called Research. The phase runs when the skill's progress state reads `current_phase == "research"`, and its objective is to gather detailed information for each competitor, with subagents as the skill's SKILL.md sets out.

Depth follows the threat level assigned to each competitor. Level 1 gets exhaustive coverage and Level 4 gets minimal coverage. Levels 1–2 are the marketed and late-stage drugs, while Levels 3–4 are early-stage. For the analyst's list, most of the effort goes to the highest-threat rivals, and the early programs receive a short treatment.